**`session.thread_status_idle` and `session.thread_status_terminated` (Managed Agents)**

`session.thread_status_terminated` and `session.thread_status_idle` may be all that a Claude Managed Agents session stream shows when the server closes a subagent's tool call. The Python reference custom tool loop (3.11+, `anthropic` 2.19.0+, beta sessions API) responds by removing every tracked call with the same `session_thread_id`: always on termination, and on idle unless `stop_reason.type` is `requires_action`.

```python
def drop_thread(thread_id: str) -> None:
    for call in list(calls.values()):
        if call.session_thread_id == thread_id:
            del calls[call.id]

match event.type:
    case "session.thread_status_idle":
        if event.stop_reason.type != "requires_action":
            drop_thread(event.session_thread_id)
    case "session.thread_status_terminated":
        drop_thread(event.session_thread_id)
```